**When I list our external keys, can I tell which AWS KMS key and IAM role a config points to?**

Look inside `provider_config`. In the example response of the Claude API's beta List External Keys endpoint, `GET /v1/organizations/external_keys`, an AWS external key has four fields there:

```json
{
  "provider_config": {
    "kms_arn": "arn:aws:kms:us-east-1:111122223333:key/abcd1234-5678-90ab-cdef-000011112222",
    "type": "aws",
    "region": "us-east-1",
    "role_arn": "arn:aws:iam::111122223333:role/anthropic-cmek"
  }
}
```

The `type` value `aws` marks the provider. `kms_arn` is the ARN (Amazon Resource Name) of the AWS KMS key, `region` is the AWS region, and `role_arn` is the ARN of an IAM role. Don't confuse this nested `type` with the `type` on the key object itself, which is `external_key` in the same example.